**On Google Cloud, I assumed ZDR only ever reaches customers one at a time. Can linking our project change that?**

It can. For Claude Models on Google Cloud (Google managed), linking a Google Cloud project in Anthropic's Verification Portal can extend zero data retention (ZDR) to all end customers in that project. The condition is that your company has accepted ZDR terms; from then on, the project-wide effect is possible. You link a project so that Anthropic can match the user profile IDs on its requests to your user profiles, and this is one way the link can alter access. Consider it beforehand, since you can't unlink the project yourself.